The "You at the front" exercise in Claude Academy's AI Fluency for Scientists (beta) practices the role in which a scientist frames the question. First, the learner steps away from Claude and spends five minutes on rough notes about how their job might change over the next year if they used AI well. Next, they ask Claude the same question, requesting five one-line ideas, without showing the notes. The course expects those ideas to be sensible but close to what Claude would tell anyone in the field. Finally, the learner shares the notes in the same chat and asks Claude to build on them.